The confirmation rules of the QuickDesign skill (`confirmation-rules.md` in the quickdesign plugin of the anthropics/claude-plugins-community repository) tell Claude to keep mid-flight progress updates out of `AskUserQuestion`, the tool that gives the user a clickable picker of options. The example given is "Seg 2 done, moving to Seg 3", a message sent partway through a multi-segment video job. According to the rules, updates of this kind "are status, not decisions."